A small business owner who repeats the same chore by hand may prefer to ask for it by name or have it run on a schedule. Anthropic's Small Business plugin meets this need by observing the task or hearing it described, separating the changing parts from the constant ones, writing a reusable skill with checkpoints for approval, registering that skill with the router and sharing it with the team. The skill that does this work is `build-agent`, defined in `small-business/skills/build-agent/SKILL.md` of the anthropics/knowledge-work-plugins repository on GitHub.